**Q: Explanatory Output Style plugin: do I have to switch it on every session?**

No. Installing the Explanatory Output Style plugin from the Claude marketplace is the one step required, and from then on it activates automatically on each new session. The plugin is built as a session hook. Its listed contents are a `SessionStart` hook, meaning a hook that runs when a session starts. That hook is how the plugin recreates the deprecated "Explanatory" output style, in which Claude adds educational insights about implementation choices and codebase patterns to its responses.